A fleet-dispatch agent on Claude Sonnet 5.5 has hundreds of logged conversations, and its developer plans to resend all of them to the API to learn where Claude's reasoning goes missing.

The cause being hunted is a preserved-thinking prefix break: the application changed the `system` prompt, the `tools` or an earlier message, so later `thinking` blocks no longer match their `signature`. Replays are billed, so two other steps come first. The developer diffs consecutive request bodies from the same conversation and reads the code that assembles them. Both show where to look before any money goes to replays.

They matter again afterwards. The API's diagnosis is the strongest evidence and names the shape of the edit, for example `pattern=first_message_rewritten` on the Claude API. The diff and the code read then pin that shape to a specific line in the dispatch agent.